**Remove Slack Channel: 403 error codes**

Remove Slack Channel, the beta Claude API endpoint `DELETE /v1/organizations/claude_tag/slack_channels/{id}` for Claude Tag, has four error codes that come with HTTP status 403. Each appears as the value of `error.details.error_code` in the response body:

- `api_key_scope_missing`
- `claude_tag_writes_not_enabled`
- `compliance_configuration_restricted`
- `organization_level_scoped_api_key_required`

The endpoint can also return the API's general HTTP errors, as any method can.